A **Legacy ZDR** (Zero Data Retention) workspace needs Anthropic's authorization before it can use a Claude model that requires data retention. The authorization is given to the organization and covers using that model under Legacy ZDR. Requests to the model fail without it. There are two other places to send them from: a workspace that uses Enterprise Frontier Safeguards (EFS), the beta ZDR offering for eligible organizations, or a workspace on Anthropic-managed storage. In the second case, Anthropic stores encrypted copies of the prompts and responses.